**Handling unknown or missing product labels on local sessions**

A client reading Claude Compliance API local sessions should expect two cases beyond the product labels it already knows. It may meet an unfamiliar string, because more values are added as coverage grows; the right handling is to treat that string as opaque. It may also meet `null`, which signals that the product wasn't recorded for that session. Both cases apply to the `product_surface` field.